**`BetaManagedAgentsAgentMessageContentBlock` as the element of `content` (Rust SDK)**

`BetaManagedAgentsAgentMessageContentBlock` is the type of each item in the `content` list of an `AgentMessage` event from Claude Managed Agents (beta). The event has this list rather than a single string. A Rust client walks through it, picks out the `Text` variants and reads the `text` field of each to get the agent's words. `Event` below aliases `BetaManagedAgentsStreamSessionEvents`.

```rust
use anthropic::types::beta::sessions::events::BetaManagedAgentsAgentMessageContentBlock as Block;

Event::AgentMessage(message) => {
    for block in message.content {
        if let Block::Text(block) = block {
            println!("{}", block.text);
        }
    }
}
```